The maintainer of a manufacturing quality-report generator has been refused repeatedly while removing Anthropic's registration of a retired Amazon S3 bucket. His script gives up after five minutes, and one attempt came back with a 503.

The registration is an External Storage, Anthropic's record of a customer-owned bucket for Enterprise Frontier Safeguards (EFS, in beta). It is `draining`, and getting it through the Admin API shows `status.removal_started` as `true`, so the removal is underway and irreversible. He resends this Python SDK call every few minutes:

```python
client = anthropic.Anthropic()

deleted = client.beta.organization.external_storage.delete(
    "estrg_01SDCCSbTxrXDpWc1phhtcfK"
)
```

Success can take about 30 minutes, so a five-minute limit is too short. If the delete is still refused after an hour, he contacts his Anthropic account team. The 503 error means that nothing changed, and the response to it is to try again later.